A backend developer's morning requests go to his team's cloud account, but by afternoon they are served from the shared one, although nobody changed his team membership.

The Claude apps gateway reads a developer's groups again at each token refresh. If the identity provider (IdP) leaves groups out of a refresh, the developer has no groups from then on. What follows depends on `gateway.yaml`, where a `groups` list limits an upstream (an inference destination) to the named IdP groups:

- With `oidc.allowed_groups` set, the session ends.
- Without it, requests move to an upstream that has no `groups` list, as happened here.
- Without it, and with `groups` on every upstream, requests fail with `API Error: 400 you aren't in a group that can use this gateway. Ask your administrator to add you to one`.

Upstream `groups` lists require Claude Code v2.1.314 or later on every gateway replica.